To warn a hospitality group before its supplier-sourcing assistant stops, an account manager watches the group's expected Claude bill. The assistant, which runs web searches, is refused while the bill still looks comfortably under the monthly cap.

The bill is the wrong yardstick here, because the group has a negotiated discount. With Linked billing, the beta Claude Platform feature in which a customer's Claude organization pays for an app's usage, the app's spend cap counts token costs and web search fees at list prices, before any negotiated discount. The amount that the cap counts can therefore differ from the amount on the customer's bill, and a discounted customer can reach the cap before the bill does.

Guidance for such customers should explain that the cap is measured in list-price terms, so that they choose the amount accordingly.